From a terminal, an engineer can check the work queue of a self-hosted Claude Managed Agents environment or stop a work item without writing code. That terminal should not be on the worker host: both operations authenticate with the organization-scoped API key instead of the worker's environment key, and a key set on that host is exposed to the agent's tool calls. In the `ant` CLI, the beta command for the check is `ant beta:environments:work stats`, and the one for stopping an item is `ant beta:environments:work stop`.